**Q: Why would a search for the cheapest Claude configuration open with the most capable tier?**

Because only that corner gives an unambiguous next move. Lay out model tiers as rows, strongest on top, and effort levels as columns, low on the left. The staircase walk enters top-left: the highest cost-plausible new-generation tier, at low effort. "Cost-plausible" means the tier survived a screen of projected costs.

From there, a pass against the quality floor prunes in one direction (drop the rest of the row, step down a tier) and a fail prunes in the other (step right to more effort). Starting bottom-left, a fail leaves two uphill options, a stronger tier or more effort, and you cannot choose between them without probing both.